**Q: Is there a way to remove a chat file through the Compliance API, and can I get it back if I pick the wrong one?**

Yes to the first part, no to the second. The Claude API's Compliance API has a Delete file endpoint:

```
DELETE /v1/compliance/apps/chats/files/{claude_file_id}
```

Each call targets one specific file, the one whose ID you put in place of `{claude_file_id}`. The deletion is permanent. It is a destructive operation that cannot be undone, so picking the wrong ID means the wrong file is gone for good. Check the ID before sending the request, and do not treat this endpoint as a way to hide or archive a file temporarily.